A `User-Agent` header is recommended on requests from any integration built on the Usage and Cost Analytics API, the beta Claude Platform API that reports an organization's historical token usage and cost. Setting it helps Anthropic understand usage patterns. An example of the header, with placeholder values for the app:

```text
User-Agent: YourApp/1.0.0 (https://yourapp.com)
```